An operations manager is trying to explain to executives why her chart-review team is always behind. Anthropic's Carta Healthcare case study offers figures on manual clinical data abstraction, the extraction of registry answers from medical records. Trained abstractors spend on average one hour per case combing through clinical notes and documents for specific details in the electronic medical record. Complex cases can stretch to five or six hours. At scale, a single health system might need to abstract more than 22,000 surgical cases per year, spending over 11,000 hours of labor annually. This is the manual workload that Carta Healthcare set out to reduce with Claude.